**Stopping a runaway build from eating a Claude Code session's memory**

One runaway build can take the memory that the rest of a Claude Code session needs. On Linux and WSL you can prevent that with one limit covering a session's Bash, PowerShell, and Monitor tool commands together, not each command separately. When they can't remain within it, the kernel kills one of the commands. Monitor commands were outside the limit before v2.1.246. The limit is set with the environment variable `CLAUDE_CODE_TOOL_MEMORY_LIMIT`, available from Claude Code v2.1.233, for example `CLAUDE_CODE_TOOL_MEMORY_LIMIT=4G`.